Mirroring values into HTTP headers exists so that load balancers, proxies and observability tools can route and process MCP traffic without deep packet inspection. An author deciding which tool parameters to expose SHOULD therefore pick only those with a clear infrastructure benefit, and not every parameter in the schema. The chosen ones receive the `x-mcp-header` annotation. This recommendation is part of SEP-2243, created 2026-02-04 for the Streamable HTTP transport, a historical record whose later revisions to the protocol are found in the current specification.